**Q: Building a small agent that answers questions about Claude Platform. Before it reads any docs, it should have an index of them in a form suited to a language model. Does Anthropic publish one, or do I have to crawl the site myself?**

Anthropic publishes one. Point your agent at https://platform.claude.com/llms.txt. That file, called llms.txt, is an index of the Claude Platform documentation, and it is optimized for LLMs (large language models). Claude Platform lists it among its resources for AI ingestion, meaning material prepared for a model to take in. Because llms.txt is an index, it matches the job you describe. The address is short enough to remember: the file sits directly under platform.claude.com.